Before relying on the numbers in a crypto tax account, a user may want to know that an import has completed its sync. An AI assistant can be asked to confirm this when it has access to the account. On the Claude marketplace, that confirmation is listed among the things a user can request through the Summ connector.